**Q: Shell commands used to fail in Code sessions on our Ubuntu 24.04 SSH host. Now they work, so I guess the sandbox problem was fixed?**

**A:** They work because they run without the sandbox. In third-party (3P) deployments, Claude Desktop v4.16336.0 (2026-11-03) changed Code sessions on Linux hosts where AppArmor stops the sandbox, such as Ubuntu 24.04 over SSH. Shell commands that had failed there now run unsandboxed. As a result, `coworkEgressAllowedHosts` and `allowedWorkspaceFolders` don't limit those commands. To restore the sandbox, add an AppArmor profile for bubblewrap on the host.